Developers at a travel-booking startup report something new after an update: in Auto mode, some Code turns sit idle for five minutes and then end, while others fail straight away. The company connects Claude Desktop through its own gateway, and nobody changed any settings.

The cause is a breaking change in Claude Desktop v6.28899.2 (2026-11-19): `inferenceGatewayAutoModeServerChecks` became on when unset. On Gateway connections, the gateway's provider now runs Auto mode's safety check, and requests carry session details. If no result comes back, Code waits five minutes for someone to pick Continue and then ends the turn. A gateway that refuses these requests with a 401 or 404 fails the turn.

The administrator can make the gateway pass these requests through, or set the key to `false`, which keeps the built-in check after users relaunch, until Claude Code drops it. The key must stay out of `gateway.yaml`; a Claude apps gateway won't start with it.